`PrimitiveSchemaDefinition` is the type of each property in the `requestedSchema` of a Model Context Protocol (MCP) elicitation form, the form a server requests with `elicitation/create` to get non-sensitive information from the user via the client. In the 2026-07-28 specification it is a union of four schema types. Nested objects are excluded, and multi-select enums are the only arrays it permits.

```ts
PrimitiveSchemaDefinition:
  | StringSchema
  | NumberSchema
  | BooleanSchema
  | EnumSchema
```